**Q: Is there an Anthropic example of a nonprofit staffer asking Claude about donor data before sharing it?**

Yes. Claude Academy has a tutorial titled "Claude for nonprofits in action: AI policy." It follows a development associate at a nonprofit who has thank-you letters to write. She is careful with donor information, so her first move is a question to Claude: "Can I put our donor list into Claude?" She asks it before she has connected a single tool or handed over the list. The order of events is question first, then a check of her organization's own AI use policy by Claude, then the connecting and sharing, and finally the letters.